# Design note: two ways a design or deck gets deleted

In Claude Desktop for Claude for Government, the beta Design and Slides feature has Claude make designs and slide decks beside a conversation. The feature requires Claude Desktop 6.6395.0 or later and has to be turned on by administrators. Designs and decks are listed on the **Artifacts** page, where a member clicks **Artifacts** in the sidebar and then clicks an item to reopen it. With Cowork, the same page also shows the member's other artifacts, meaning the interactive pages that Claude builds.

## Direct deletion

The first route acts on a single item. From **Artifacts** in the sidebar, the member opens the menu on the design or deck, selects **Delete**, and confirms.

## Deletion through a conversation

The second route is indirect. Deleting the conversation in which a design or deck was made can remove that work as well. The confirmation signals which outcome applies, so it has to be read before confirming.

| Confirmation | Designs and decks made in the conversation |
|---|---|
| Mentions artifacts, or is titled **Delete chat** | Deleted with the conversation, apart from the exception below |
| Any other confirmation | Stay on the **Artifacts** page |

The exception depends on the app version. In Claude Desktop 20.3155.0 or later, a design or deck that the member also changed in another conversation is spared. On earlier versions that exception does not apply, and such an item is deleted along with the rest.

For example, take a deck made in one chat and revised in a second chat. Deleting the first chat through a **Delete chat** confirmation keeps the deck on 20.3155.0 or later and removes it on older versions.